The help-desk bot at a bicycle repair chain answers the first question well, but customers always follow up: "And what if the chain still slips?" Priya, who maintains the bot, built it on the Claude Agent SDK's V1 `query()` function and has been gluing earlier exchanges into each new prompt by hand.

Her workaround exists because V1 `query()` follows a single prompt flow. For back-and-forth exchanges, the Claude Agent SDK offers the V2 Session API, whose TypeScript functions start with `unstable_v2_` and which supports multi-turn conversations. Priya creates a session with `unstable_v2_createSession({ model: 'sonnet' })`, passes customer input through `session.send()`, and reads the replies from `session.stream()`. To see a working conversation first, she can run `npm install` and then `npx tsx v2-examples.ts multi-turn` in the hello-world-v2 example of the anthropics/claude-agent-sdk-demos repository.